A question about time use can be put to Claude as "Where did my time actually go last quarter?", and one about recent activity as "What did I work on this week?" Past choices are covered by "What decisions did I make on the authentication project, and why?", scores by "How are my evaluation scores trending?", and reporting by "Draft an impact update for my manager covering the last two weeks." All five are example prompts given on the Claude marketplace listing for the Find Your Great connector, which lets Claude read a user's record of work.